A Claude Code self-hosted runner, which runs cloud sessions on your machines in the Team and Enterprise public beta, tracks three kinds of session ending in Prometheus, each split by origin through the `client_platform` label. When the runner itself terminates a session for an operational reason, not because of the session's outcome, `claude_code_self_hosted_runner_sessions_interrupted_total` records it. An ending in failure goes to `claude_code_self_hosted_runner_sessions_failed_total`. A clean ending, which covers more cases than just a plain clean exit, is counted in `claude_code_self_hosted_runner_sessions_completed_total`.